**I assumed that once my self-hosted worker was up and claiming sessions, every custom tool the agent calls would get handled. One of them never gets a result. Did I misunderstand?**

Yes, a running worker is not enough on its own. In Claude Managed Agents (beta), a custom tool call gets a result only when some worker or client serves that particular tool. When none does, the call goes unanswered and the session sits `idle` with the stop reason `requires_action`.

The fix is to serve that tool from a worker or from a client, since either one counts. Before changing code, confirm that the call isn't simply waiting on your tool confirmation, because a call that needs confirmation leaves the session `idle` with the same `requires_action` stop reason.